An API gateway administrator at an insurance broker maintains a list of request headers that may pass through to Amazon Bedrock. A team wants to retire a container of agent memories, and she needs to know which Anthropic-specific headers the call can carry.

The call is the beta Archive a Memory Store endpoint of Claude Managed Agents on Amazon Bedrock, `POST /anthropic/v1/memory_stores/{memory_store_id}/archive`, which permanently archives a memory store (a named container for agent memories). It accepts two headers, both optional. `anthropic-version` is a string, and `anthropic-beta` is an array of AnthropicBeta values. Anthropic's example request sends them like this:

```bash
-H 'anthropic-version: 2026-10-21' \
-H 'anthropic-beta: managed-agents-2026-04-01'
```

She allows both. The example request also carries `x-amz-security-token` with the AWS session token, alongside SigV4 signing, so she accounts for that too.